`actor` is a field on each Claude project activity and RBAC (role-based access control) role activity returned by the Claude Compliance API at `GET /v1/compliance/activities`, such as `claude_project_viewed` or `rbac_role_assigned`. Its value is one of twelve object types, among them `APIActor`, `UserActor` and `UnauthenticatedUserActor`. The same activities share five optional fields: `type`, `id`, `created_at`, `organization_id` and `organization_uuid`. Of those five, `organization_id` and `organization_uuid` can also be null.